**Incident review: the triage agent that was archived by mistake**

*What happened.* A logistics team runs ticket triage on Claude Managed Agents, a beta feature that needs the header `anthropic-beta: managed-agents-2026-04-01`. An agent there is a saved configuration, and a session is one run that references it. During a tidy-up, an engineer meant to retire a test agent but sent ArchiveAgent (`POST /v1/agents/{agent_id}/archive`) with the production ID.

*Impact.* Sessions that were already using the agent carried on without interruption, because archiving leaves existing sessions running. New tickets stalled, since a new session cannot reference an archived agent. The agent had also become read-only.

*Why the rollback failed.* The engineer looked for a way to restore the agent and found none. Archived is the terminal state of an agent, and the API has no unarchive operation.

*Recovery.* CreateSession (`POST /v1/sessions`) needs an agent that already exists, so the team first saved the configuration again with CreateAgent (`POST /v1/agents`) and then pointed the ticket service at the new agent ID.

*Contributing factor.* The engineer assumed that archiving was the gentle option next to deleting. Sessions do offer both, through DeleteSession (`DELETE /v1/sessions/{session_id}`) and ArchiveSession (`POST /v1/sessions/{session_id}/archive`). Agents have no delete operation at all, so the permanent archive is the only way to retire one.

*Follow-up.* The tidy-up script now prints three lists before it asks for confirmation: the agents from ListAgents (`GET /v1/agents`), the versions of the chosen agent from ListAgentVersions (`GET /v1/agents/{agent_id}/versions`), and the sessions from ListSessions (`GET /v1/sessions`), reading every page because that call is paginated.